**What do you have to feed Claude Cowork to get homepage concepts the way Zapier's product marketing lead does?**

Joe Stych, Zapier's Head of Product Marketing, starts with two key inputs. One is the existing homepage, which serves as the baseline. The other is project-specific product marketing guidance covering voice, positioning intent and operating context. He said these are loaded through custom skills, which are reusable instructions encoding how his team writes and thinks about positioning. For the setup, Stych connected Cowork to Zapier's homepage, to a custom skill he built with the product marketing (PMM) guidelines, and to internal tools through Zapier MCP, so it could pull context such as Slack threads and Glean searches.